Finding `@supabase/supabase-js` in a project's dependencies tells the claude-automation-recommender skill, in the Claude Code Setup plugin, that the project runs on Supabase. Two other signals appear alongside it: a need for auth together with a database, and real-time features like live data sync. In these cases Claude can benefit from querying tables, managing auth and reaching Supabase storage directly, and the MCP (Model Context Protocol) server the skill recommends for that access is Supabase MCP.